**Code review: starting a lead agent that spawns helpers**

The change under review follows the async subagents pattern from the June 2026 Claude Cookbook recipe "Async multi-agent orchestration", written in Python with `anthropic.AsyncAnthropic()` and `claude-opus-4-8`. Here `run_agent` is the recipe's function for running an agent, `hub` is its message hub, `helpers` maps helper names to `asyncio` tasks, and `task` holds the lead's instructions.

```python
return await run_agent(
    hub,
    "lead",
    system="You are the lead.",
    first_user_turn=task,
    tools=SUBAGENT_TOOLS,
    extra_dispatch={"create_subagents": _create},
)
```

**Comment 1: the tool list is incomplete.** `SUBAGENT_TOOLS` covers only the lifecycle: `create_subagents`, `get_status` and `kill_subagents`. The lead also has to receive reports, so the recipe passes `tools=[*SUBAGENT_TOOLS, *BASE_TOOLS]`, where `BASE_TOOLS` holds the messaging tools that every agent gets.

**Comment 2: two handlers are missing.** `extra_dispatch` maps a tool name to the Python function that handles it. All three lifecycle tools need an entry: `_create`, `_status` and `_kill`.

**Comment 3: nothing cleans up.** If the lead's run ends without dismissing its helpers, their tasks stay alive. In the recipe, `run_spawn_lead` puts the run inside `try`/`finally`, cancels each task still tracked and then awaits them all.

Requested version:

```python
try:
    return await run_agent(
        hub,
        "lead",
        system="You are the lead.",
        first_user_turn=task,
        tools=[*SUBAGENT_TOOLS, *BASE_TOOLS],
        extra_dispatch={
            "create_subagents": _create,
            "get_status": _status,
            "kill_subagents": _kill,
        },
    )
finally:
    for t in helpers.values():
        t.cancel()
    await asyncio.gather(*helpers.values(), return_exceptions=True)
```